**Q: I came across something called DevExpress Office & PDF File API in the Claude marketplace. What is it?**

It is a plugin, listed in the Claude marketplace with an "Add to Claude" link, that provides a set of DevExpress Office File API skills. The stated purpose of those skills is headless .NET document automation. The included skills are named after the DevExpress library each one covers, such as devexpress-office-file-api-pdf for PDF files and devexpress-office-file-api-presentation for PowerPoint presentations. If your work involves writing .NET code that produces or processes documents with DevExpress libraries, that is the kind of task the DevExpress Office & PDF File API plugin addresses.